**Untrusted input, as the term applies to the bash tool**

Untrusted input is the status of every command that Claude requests through the bash tool (`bash_20250124`) on the Claude API. The bash tool is a client tool, which means the developer's application executes the command, and it executes whatever was asked for. Two deployment rules follow from that status. First, the bash session runs in an isolated environment, with a container or a virtual machine as typical choices. Second, it runs under the least-privileged user that can still complete the work.